**Our FAQ entries each run two or three sentences, and I want Claude to cite a whole entry as one unit. Can I set the citation boundaries myself?**

Yes, with a custom content document in the Claude API's citations feature. You split the material into text blocks, and the API leaves those blocks as they are, with no further chunking. Each block becomes one chunk, and a chunk is the smallest unit that Claude can cite. One block per FAQ entry therefore means that no citation can point at less than a full entry. For finer citations, supply smaller blocks.

```json
{
  "type": "document",
  "source": {
    "type": "content",
    "content": [
      {"type": "text", "text": "Returns take 5 days. Shipping is free."},
      {"type": "text", "text": "Gift cards never expire. They work online."}
    ]
  },
  "citations": {"enabled": true}
}
```